An administrator who wants to know whether a plugin marketplace would synchronize into claude.ai can test it first, with nothing connected and nothing stored. The marketplace directory is compressed into a `.zip` file and uploaded, and a validation report comes back. This dry run is offered to Claude Enterprise organizations (not those with HIPAA readiness enabled) through the Plugins API. The request is `POST /v1/organizations/plugin_marketplaces/validate_archive`, and the endpoint's name is Validate Plugin Marketplace Archive.